Settings that disagree with each other cause two different proxy errors on an MCP tunnel in Claude Enterprise. Suppose a Docker Compose install lists a name under `servers` in `config/tunnel-client.yaml` but `config/mcp-proxy.yaml` has no route for it. Adding the missing route is the fix for `no route for host`. Now suppose the `tunnel_domain` in a proxy log line isn't the domain on the tunnel's page, under **Organization settings > Tunnels** in claude.ai. Correcting the wrong tunnel domain or ID is the fix when that line says `refused inner TLS handshake`.